**Three levels of hosting in Claude Managed Agents, and what each one moves**

Claude Managed Agents is in beta (header `managed-agents-2026-04-01`) on the Claude API, Amazon Bedrock, Claude Platform on AWS, and Claude Models on Google Cloud (Anthropic managed). Amazon Bedrock is a separate case, since AWS operates the service there. Elsewhere, hosting can be pictured as three levels.

**Level 1: cloud environment.** Anthropic runs the sandbox, the isolated workspace for the agent's commands and files. Anthropic receives the sandbox's files and state, plus the conversation history, tool results, skills and memory stores.

**Level 2: self-hosted sandbox.** A worker program on your infrastructure executes the bash and file tool calls, and the sandbox's files and processes stay with it. History, tool results, skills and memory stores reach Anthropic as before. The model can only see a tool's result by way of the Anthropic-operated service. Moving from level 1 to level 2 alters neither compliance coverage nor how long conversation history is kept. On Claude Platform on AWS and Claude Models on Google Cloud (Anthropic managed), memory stores aren't usable at this level.

**Level 3: self-hosted Claude Managed Agents.** You run the whole service rather than just the sandboxes, so agents, sessions and session history are stored on your infrastructure. Each model request, by default, still sends conversation history and tool results to Anthropic. Ask your Anthropic account team for access.

Retention follows its own rule. Sessions are stateful, and their transcripts remain until you delete them. The feature is not eligible for zero data retention (ZDR), with one exception: self-hosted Managed Agents under Legacy ZDR.